A university that wants to bring Claude to its students and faculty uses the Anthropic offering meant for universities, and it puts the account in the hands of its Admins, Owners, and Primary Owners. Those three roles handle setup and ongoing management, while students and faculty are account users. The name of this university offering is Claude for Education.